The ClickUp plugin in the Claude marketplace comes with 13 listed tools. In the order given on its claude.com page, they are `getTaskById`, `addComment`, `updateTask`, `createTask`, `searchTasks`, `searchSpaces`, `getListInfo`, `updateListInfo`, `getTimeEntries`, `createTimeEntry`, `readDocument`, `updateDocumentPage` and `createDocumentOrPage`. The plugin's stated purpose is working with tasks, documents, comments and time tracking through natural language commands.